`claude-sonnet-4-5-20250929` and `claude-sonnet-4-5` are the two model IDs, the strings that name a model in a request, for Claude Sonnet 4.5 on the Claude API:

```
claude-sonnet-4-5-20250929
claude-sonnet-4-5
```

Now that Claude Sonnet 4.5 is retired on the Claude API, as the Claude changelog reported on Nov 30, 2026, a call to either ID returns an error. An app that still sends one of them stops working and stays broken until someone changes it.